Every Friday, an internal communications editor has Claude draft a news page in HTML, then downloads it and uploads it to the team's SharePoint site by hand. Claude can do the publishing step itself.

With Claude Desktop 19.9903.0 or later and the local Microsoft 365 connector, Claude publishes an HTML page by saving the file into the site's pages library. It uses the same tools that save files: `sharepoint_upload_file` or `sharepoint_update_file`. The site's owner may need to allow HTML files in that library first.

Her administrator should review `toolPolicy`, the approval setting in the connector's entry. An `"allow"` covering either tool, whether it names the tool or comes from `"*"`, also lets Claude publish without asking. An `"allow"` written before the update has that same effect as soon as a device updates.